From `ant` 2.17.0, `--profile <name>` comes with a failure rule in the Anthropic CLI. The request fails when the named profile does not exist, and also when it exists but is not logged in. Exported `ANTHROPIC_API_KEY` and `ANTHROPIC_AUTH_TOKEN` values cannot rescue it, as the flag makes the request ignore them. The exception is a credential passed with `--api-key-stdin` or `--auth-token-stdin`. `ant beta:worker` ignores `--profile`.